When a batch of Claude requests was submitted with the wrong prompts, it can be called off through the Message Batches API. The batch that comes back from the cancellation call shows `"canceling"` as its `processing_status`. TypeScript code does this with `client.messages.batches.cancel` from `@anthropic-ai/sdk`, passing the ID of the previously created batch, `messageBatch.id`.

```typescript
const { processing_status } = await client.messages.batches.cancel(
  messageBatch.id,
);
console.log(processing_status); // "canceling"
```